**I've run a few desktop tasks through Claude Code's screen control and it sometimes stumbles. Why release it in this state, and where do I report problems?**

Anthropic is sharing computer use, the feature that lets Claude click, type, and navigate your screen in Claude Cowork and Claude Code, early on purpose: it is the kind of capability that improves with real usage. It is in beta in the Claude Desktop app for Pro, Max, and Ultra plans. It works well for many tasks but may struggle with complex multi-step workflows, which sometimes need a second try. When something doesn't behave as you expected, report it with the in-app feedback button. Claude makes mistakes, so begin with apps you trust and monitor its work.